Getting Google Cloud ID tokens through Workload Identity Federation takes two things for Claude Code's self-hosted Agent Proxy. The federated principal must hold the Service Account Token Creator role on the service account, and the credential file must include `service_account_impersonation_url`. A credential file that uses service account impersonation has a matching role requirement: its source credentials or federated principal need Service Account Token Creator on the service account too.